**`claude_tag_metrics` in List User Activity**

`claude_tag_metrics` is an optional field covering Claude Tag activity in Slack by a user who has linked a Claude account. List User Activity (`GET /v1/organizations/analytics/users`), a beta Claude API endpoint for Claude Enterprise organizations with a `read:analytics` key, includes it on rows. Deployments that do not offer Claude Tag reporting omit it from the response. Activity by Slack users who have not linked an account appears only in the `/summaries` Claude Tag counts, so the per-user rows do not add up to those counts.